# Decision Guide: When an MCP Server Needs More Than Plain Tools

Most Model Context Protocol (MCP) servers start with tools and never need anything else, according to the `build-mcp-server` skill in Anthropic's mcp-server-dev plugin. The skill still lists other primitives so that developers do not reinvent them. Who triggers each one is a practical way to tell them apart.

**Do you want docs, files or data available as browsable context?**
Use Resources. The host app triggers them, not Claude.

**Do you want a canned workflow that a person starts?**
Use Prompts. The user triggers one as a slash command, such as "/summarize-thread".

**Does your tool's own logic need LLM inference?**
Use sampling, which the server triggers in the middle of a tool call.

**Does a tool need to ask the user something partway through?**
Consider elicitation first. The server triggers it mid-tool as well, and it collects input without any UI being built: the server sends a flat JSON schema and the host renders a native form. The skill warns that host support is new. Claude Code shipped it in v2.1.76, Desktop support is unconfirmed, and the SDK throws if the client does not advertise the capability, so check `clientCapabilities.elicitation` first and keep a fallback.

**Is a flat form too limited?**
If the interaction requires custom layout, large searchable lists, visual content or live updates, elicitation's constraints do not fit. The skill then tells Claude to recommend an MCP app, a server with interactive widgets rendered in chat, and to hand off to the `build-mcp-app` skill.

Further detail is in the skill's `references/resources-and-prompts.md`, `references/elicitation.md` and `references/server-capabilities.md`.